**Pathmode context, prompt and workspace tools**

The Pathmode plugin in the Claude marketplace, which connects AI agents to a product team's Intent Layer, includes five context, prompt and workspace tools among those it lists:

```
export_context
sync_context
get_agent_prompt
get_workspace
get_constitution
```

Two of the five names end in context, and the other three begin with get. Pathmode's listing gives these tools by name only.